**`sessions.delete` and `sessions.archive` (Anthropic Python SDK, beta)**

`client.beta.sessions.delete(session_id)` deletes a Managed Agents session in the Anthropic Python SDK by sending DELETE `/v1/sessions/{session_id}`, and it returns a `BetaManagedAgentsDeletedSession`. A separate method, `client.beta.sessions.archive(session_id)`, archives the session through POST `/v1/sessions/{session_id}/archive` and returns a `BetaManagedAgentsSession`. Each is a beta method whose single argument is the session ID.

```python
# client: Anthropic Python SDK client
deleted = client.beta.sessions.delete(session_id)   # BetaManagedAgentsDeletedSession
archived = client.beta.sessions.archive(other_session_id)  # BetaManagedAgentsSession
```